**Daily token counts per Claude model for my org. Which request?**

Use the usage endpoint of the Usage and Cost Analytics API, which needs an organization credential (individual accounts have none). Group by model, ask for one-day buckets, and raise the row limit:

```
GET /v1/organizations/analytics/usage
  group_by[]=model
  time_bucket_width=1d
  starting_at=<a UTC midnight>
  ending_at=<a later UTC midnight>
  limit=1000
```

Put both `starting_at` and `ending_at` on UTC midnights. If you want totals for the period and don't need the day-by-day view, leave out `time_bucket_width`. The response then has one row per model covering the whole range.